**How do I get a second pair of eyes when someone waives a security control?**

*New to Security posture. People can apparently sign off on not meeting a control, and my lead wants to hear about it.*

That sign-off is an accepted risk, and it appears in Compliance API Activity Feed activities as the status `accepted_risk`. With the activities stored in your SIEM, use this rule, written in no particular query language:

```sql
type == "org_security_control_attestation_updated"
AND status == "accepted_risk"
AND actor.type != "system_actor"
```

Route the alert to a second person who can review the decision. The last line drops automatic changes, which keep the status without being an acceptance. Run the rule over activities stored since its last completed run.